The chain view on the Claude for Government Config page shows two things about a setting: the value currently in effect and where that value came from. An administrator opens it by expanding the setting. One exception applies to settings that may contain secrets, such as telemetry headers. Those are never echoed back, so the chain view indicates that a value is set without revealing what the value is.